# Troubleshooting Failed Runs of a Claude Managed Agents Deployment

Every time a scheduled deployment in Claude Managed Agents fires, the platform records a deployment run with a `drun_…` ID. Diagnosis starts from that record.

**Find the failures.** List the runs for the deployment, and add the filter `has_error=true` to see only those that failed:

```
GET /v1/deployment_runs?deployment_id=…
```

Each run includes `trigger_context:{type:"schedule"|"manual", scheduled_at}`, which shows whether the schedule or a manual call started it. A successful run has a `session_id`. A failed one has an `error.type`, for example `environment_archived_error`, `agent_archived_error` or `session_rate_limited_error`.

**Symptom: the run was rate limited.** The trigger is recorded and is not retried on the spot. The next attempt comes at the next scheduled occurrence. For context, the Managed Agents API allows each organization 300 requests per minute on create endpoints and 1,200 per minute on read endpoints, and organization spend limits and tier rate limits apply too.

**Symptom: the deployment paused itself.** This happens when a subagent is archived, or when the environment or a vault the deployment needs is archived. The next run is recorded as failed, and the deployment auto-pauses so the problem can be fixed. While it is paused, a manual run through `POST /v1/deployments/:id/run` is still permitted, which makes it a way to test the fix. Unpausing resumes from the next occurrence, with no backfill of missed runs.

**Symptom: the deployment is archived.** Archiving or deleting the deployment's agent causes the deployment to auto-archive. Archive is a terminal state.